A product manager choosing a model for a developer tool distrusts leaderboard scores and wants to hear from a company that compared options on the work programmers actually do. Tabnine, an AI coding assistant, made such a comparison. Anthropic's case study reports that after evaluating competitors, Tabnine found Claude delivered superior performance in real-world developer scenarios. The model the team examined in that evaluation was Claude 3.5 Sonnet, whose code explanations and code completion impressed them. The finding is Tabnine's conclusion from its own evaluation, and it concerns practical developer work. The product manager can cite it as a customer's result when weighing models, while running a comparison on her own product's use cases.